Locating a function's definition, finding every reference to a variable, and catching errors in real time across a whole TypeScript or JavaScript project are navigation and checking tasks that Claude Code can handle with a language server. Go-to-definition, find references and real-time error checking, all project-wide, are what the claude.com marketplace credits to the plugin called TypeScript LSP.